A district science coordinator whose schools use OpenSciEd (OSE) fears that splitting a lesson into levels will break the curriculum's shared routines. The science reference of Anthropic's `k12-lesson-differentiation` skill handles this: when OSE use is confirmed, three additional elements become non-negotiable across all tiers.

The consensus model is the class model that all tiers contribute to and revise. Below students get a partial model template, At students get a blank model, and Above students extend the model to account for an additional case.

The driving question board (DQB) is one that all tiers add to and reference.

The structure of the CER, the explanation students write, stays consistent, and only the frame support differs. Below gets sentence support, At gets the prompt only, and Above has a counter-argument plus rebuttal added. These three come on top of the five elements every differentiated science lesson includes.